A startup can lose the ability to read its own data, and can neglect its first users in pursuit of an unproven audience, when it enters a meaningfully different market too soon. The new market brings user behaviors, payment infrastructure, compliance requirements and baseline expectations that the product was never designed for, which adds too many variables at once. Anthropic labels this Launch stage risk "Expansion before you're ready" in its guide "The Founder's Playbook: Building an AI-Native Startup."